Where a Microsoft Entra ID tenant enforces Conditional Access device policies or token-protection policies, Claude Desktop on 3P has a sign-in flow that can satisfy them. It relies on Company Portal on macOS and Web Account Manager on Windows; Linux machines cannot use it. Microsoft Entra ID is a requirement. The administrator enters `https://login.microsoftonline.com/{tenant-id}/v2.0` as the `issuer` inside `inferenceIdpOidc`, the identity provider object, and adds the redirect URIs to the application registered in Entra ID. The flow is selected by setting `inferenceIdpAuthFlow`, a key available since version 2.7032.0, to `broker`.